Tax-aware portfolio transition analysis reaches advisors' daily work through a connector for Claude for Financial Advisors. Writing on November 9, 2026, Anthropic said the connector had been announced the previous month by J.P. Morgan Asset Management. What it brings into Claude for Financial Advisors is ActiveTax Technology®, which comes from 55ip.